**Narrowing down memory history in Claude Managed Agents**

An audit of a memory store in Claude Managed Agents (beta) often concerns only part of its history of memory versions, the snapshots recorded at each mutation. The history can be limited to a single memory with `memory_id`, to a type of change with `operation`, to a session with `session_id`, or to an API key with `api_key_id`. A time window is set through `created_at_gte` and `created_at_lte`. All six are filters of `GET /v1/memory_stores/{memory_store_id}/memory_versions`, known as ListMemoryVersions.